**Counting `prefix_binding_mismatch` responses per session**

`prefix_binding_mismatch` is an entry that can appear in a Claude API response's `input_transformations` field, which is returned with the beta `thinking-binding-controls-2026-08-01`. It is the signal to track while `prefix_mismatch_behavior: "drop_block"` is in use and `thinking` blocks invalidated by a history edit are being dropped. For each session, count the responses that carry such an entry. The count tracks the damage and does not cure it; the underlying edit still needs a fix.